Sensor data recorded near a breakdown is not the same as data that covers the breakdown. For that case, where the pulled window of readings misses the failure event, the instruction is to "say so and do not reason from adjacent data as if it were the event." The wording comes from Step 2 of breakdown-diagnosis, the Claude for Manufacturing skill that ranks likely causes when a machine goes down, and it follows a requirement that Claude confirm the window's coverage.